**We've had an integration on a beta version of the computer use tool for a while. My understanding is that it didn't get cut off when the tool went GA, but that moving to the new version takes real code changes. Is that right?**

Yes, on both counts. When Anthropic announced that the computer use tool was generally available, it said the earlier beta versions remained available for existing integrations, so yours could stay on its beta version. The new toolset version, `computer_toolset_20260801`, is not a drop-in replacement, though. According to Anthropic's changelog on claude.com, upgrading changes two things: the request shape and the tool handling. Expect to revise both the requests you send and the code that handles the tool.